Writing task instructions by hand into a Claude API prompt runs to 5,000-10,000 tokens on every request, with variable quality, by the figures in a Claude Cookbook tutorial published October 14, 2025. The alternative it presents keeps only a name and description in context, at minimal token cost, and spends roughly 5,000 tokens on the full instructions only when they are actually used. That alternative is Skills, the beta feature that packages instructions, executable code and resources for Claude to load on demand.